**Q: Honestly I haven't looked at my account in a while, and there's definitely some money in there, though I couldn't say how much. Could that be why my Claude payment bounced?**

It could. Having some money available isn't enough, because the payment method has to have sufficient funds to cover the total amount of your Claude purchase. Verify the available funds against the full total before you try again. If you're unsure about your account balance, Anthropic recommends contacting your bank directly for assistance. While you're in touch with the bank, you can also ask why the card was declined, since Anthropic doesn't receive detailed decline reasons from issuing banks.